**First time building on the Claude API! My tutoring chatbot runs on Claude Opus 4.8, and I'd love it to sound friendlier. Is there something simple I can add?**

Yes, a short tone instruction in your prompt is the way to do it. For a warmer or more conversational voice, add something like this:

```text
Use a warm, collaborative tone. Acknowledge the user's framing before answering.
```

The instruction is useful because Claude Opus 4.8's default runs the other way: it tends to be direct and opinionated, with little phrasing that leads by validating the user and only sparing emoji use. The first sentence of the snippet sets the overall tone, and the second has the model recognize how your student put the question before it answers.